Each night a container assembles a neighborhood newsletter and calls the Claude API through Anthropic's `ant` CLI. No person is present to sign in, so it uses Workload Identity Federation, the authentication method meant for non-interactive workloads such as CI, servers and containers. The team's federation rule needs a workspace ID. The engineer exported `ANTHROPIC_WORKSPACE_ID` in the container and assumed that would supply it.

That variable alone falls short: without a profile, `ant` doesn't pass `ANTHROPIC_WORKSPACE_ID` into the exchange. The workspace ID belongs in a federation profile, a named configuration, under the `workspace_id` key, and `ANTHROPIC_PROFILE` must be set to that profile's name.

For an existing federation profile called `newsletter`:

```sh
ant profile set workspace_id wrkspc_01... --profile newsletter
ANTHROPIC_PROFILE=newsletter ant models list
```

`ant profile set` only edits profiles and never creates one.